**Q: I'm pulling an agent's MCP servers into Terraform. Am I right that the server address is treated as a sensitive value?**

You are. The `anthropic_beta_agent` data source in the Anthropic Terraform provider has a read-only `mcp_servers` attribute list for the Claude Managed Agents agent it retrieves. Each entry in that list has a nested attribute called `url`, and inside it are two Strings: `name` and a second field also called `url`. The inner `url` value is the one marked Sensitive, while `name` carries no such marking. Watch the repeated word, because the address of the first server sits at `mcp_servers[0].url.url` and its name at `mcp_servers[0].url.name`.